**PHP arguments like `environmentID` and `apiKey` are camelCase, so I wrote the Managed Agents environment config keys that way too. Correct?**

Change them: the keys inside the documented `config` array are snake_case. For a Claude Managed Agents cloud environment with limited networking, the array passed to `$client->beta->environments->create` looks like this:

```php
$config = [
    'type' => 'cloud',
    'networking' => [
        'type' => 'limited',
        'allow_package_managers' => true,
        'allow_mcp_servers' => true,
    ],
];
```

Notice that `type` appears at two levels. The outer one, `'cloud'`, describes the environment, while the inner one, `'limited'`, describes its networking. The two `allow_` flags are nested in `networking`, beside the inner `type`.